**New to asyncio and to Claude Managed Agents. How do the client and the worker fit together in Python for a self-hosted environment that stays up?**

Build an async client authenticated with the environment key (generated in the Console), hand it to `EnvironmentWorker`, and run the worker as a task:

```python
import asyncio
import os
from anthropic import AsyncAnthropic
from anthropic.lib.environments import EnvironmentWorker


async def main() -> None:
    environment_key = os.environ["ANTHROPIC_ENVIRONMENT_KEY"]
    environment_id = os.environ["ANTHROPIC_ENVIRONMENT_ID"]
    async with AsyncAnthropic(auth_token=environment_key) as client:
        worker = EnvironmentWorker(
            client,
            environment_id=environment_id,
            environment_key=environment_key,
            workdir="/workspace",
        )
        task = asyncio.create_task(worker.run())
        await task


asyncio.run(main())
```

The key appears twice: as the client's `auth_token` and as the worker's `environment_key`. `worker.run()` loops until cancelled. Wrapping it in a task gives you a handle for shutdown; cancel that task on `SIGINT` or `SIGTERM` rather than killing the process, so changed memory files get uploaded.